Reversing a denial is not as simple as approving the same Connector Request through the beta Connectors API for Claude Enterprise. No member is waiting on a `denied` request, so enabling the connector would not change that status. An organization can instead turn the connector on in claude.ai's settings, or lift any Connector Request Block and wait for a member to ask again before approving. Until then, Approve Connector Request answers `400` with `connector_request_denied`.